**Must I re-explain our branding to Claude for every design request?**

*I make new promos monthly and assumed repeating the whole brief each time was unavoidable.*

It is avoidable. Once you have refined your brand materials to your satisfaction, turn the workflow into a Skill, a reusable package of expertise that Claude applies to later requests. Have a conversation with Claude about creating a skill that captures your specific branding approach, then upload your style guidelines and reference documents to it. Future design requests apply that expertise automatically, which keeps quality consistent without you explaining the brand again.